`efs_edc_20261119` is the key in a Claude user profile's `policy_attestations` field that marks one of your customers (an "end customer") as eligible for zero data retention (ZDR). You set it by updating the profile with `POST /v1/user_profiles/{id}`, and any other keys in `policy_attestations` keep their values. The update depends on a beta: the `anthropic-beta` header has to include `platform-efs-attestation-2026-11-05` and can't include any beta whose name begins with `user-profiles-`. For a customer matched against a version of Anthropic's eligibility list, the request body looks like this:

```json
{
  "policy_attestations": {
    "efs_edc_20261119": {
      "type": "list",
      "eligibility_list_id": "elst_011CZkZEw1jJdr7oATSiWoB2"
    }
  }
}
```